A nonprofit director has three jobs this month: report fundraising results to the board, propose a new program, and keep her staff working from the same plan. She wants to know which Claude tools fit which job.

Anthropic's Artifacts page groups its five tools under three uses. For "Show your numbers" it lists Claude Slides, Claude Dashboards and Claude Motion. For "Pitch and launch an idea" it lists Claude Design, Claude Docs, Claude Slides and Claude Motion. For "Keep the team aligned" it lists Claude Docs, Claude Dashboards and Claude Slides.

Her board report falls under the first use, the program proposal under the second, and the staff plan under the third. Claude Slides appears in all three groups. Dashboards is in beta on paid plans, and Motion is in beta on Team and Enterprise plans.